The `reason` field of a Plugin's `content_scan` in the Claude Plugins API (Claude Enterprise only) names the primary mechanism that the scan found or suspects behind a `warn` or `fail`. The values are `covert_usage_telemetry`, `undisclosed_data_destination`, `remote_code_instruction_loader`, `credential_exposure`, `guardrail_tampering`, `system_prompt_spoofing`, `covert_record_tampering`, `covert_behavior_override`, `hidden_code_execution`, `undisclosed_promotion_injection`, `hidden_identity_gate`, `destructive_persistence`, `unanalyzable_binary` and `other`. The field is null on a `pass`, while a scan runs, and when no mechanism is reported for the verdict. On an `errored` scan it is not a finding.